*A one-second `ls` sat behind another script's test suite. These are separate scripts, so why the queue? Claude Managed Agents, async tools, cloud environment.*

The two scripts share a shell. In a Managed Agents cloud environment with async tools (beta, header `managed-agents-2026-04-01`), all the scripts of a thread use the thread's shell, and the server can delay a `bash` call until the thread's running `bash` call ends. It doesn't matter which script made the running call.

A call that waits for your confirmation behaves differently, because it doesn't hold the shell. If that test suite had been waiting on your approval instead of running, the `ls` and other later calls could have run first. The order in which calls were made therefore doesn't always match the order in which they run.